What Claude is shown after a rule in Anthropic's hookify plugin triggers should name the thing detected, give the reason it is a problem, and offer alternatives or best practices, with bold text and lists where they aid clarity. That advice comes from the writing-hookify-rules skill. The text itself is whatever markdown sits below the rule file's frontmatter, known as the message body. An excerpt from the skill's console.log example:

```markdown
You're adding console.log to production code.

**Why this matters:**
- Debug logs shouldn't ship to production
- Console.log can expose sensitive data
- Impacts browser performance
```